A developer at a theater chain is puzzling over what a shopping cart should even mean when the goods are seats that are reserved only briefly. The entertainment example in the anthropics/commerce-agents repository gives one worked answer in `MockTicketing`, found in `api/mock_ticketing.py`. This class is the example's `StorefrontBackend`, the mock backend on the buyer's side. In it, the cart is the session's live holds, the tickets currently held for that session on the server timer. Two other choices in the class bear on what the buyer is told. `get_disclosure` itemizes the fees, which serves a question such as "What's the face value and what are the fees?" Resale rows, the listings from fans reselling tickets, carry a value score.